**Who picks the model for a session on Bedrock or Agent Platform**

In a Claude Code self-hosted environment, a public beta feature for Team and Enterprise plans, the model for each session comes from Anthropic's control plane, including when requests go to Amazon Bedrock or Google Cloud's Agent Platform. If none is supplied at start, Claude Code falls back to its default for that provider. Operators who copy a provider setup example into the runner's environment find that the model setting has no effect, because the runner strips two variables before spawning sessions: `ANTHROPIC_MODEL` and `ANTHROPIC_DEFAULT_MODEL`.